**How to work through a Flutter video session build with the zoom-video-sdk-flutter skill**

The `zoom-video-sdk-flutter` skill in the partner-built Zoom plugin for Claude (repository anthropics/knowledge-work-plugins) links a set of documents for building on the Zoom Video SDK in Flutter. The steps below match those documents and the skill's notes to the parts of a build.

1. **Set up the project.** The setup guide, `examples/setup-guide.md`, covers package setup and platform prerequisites.

2. **Put credentials on the backend.** The skill says to keep SDK credentials server-side and to generate the JWT token (JSON Web Token) on the backend, so token generation does not belong in the Flutter app.

3. **Bind listeners early.** According to the skill, the SDK has a helper-based API surface and an event model. Since integration is strongly event-driven, the listener flows that handle SDK events should be bound early. `examples/event-handling-pattern.md` covers listener mapping and action routing.

4. **Join with a token.** `examples/session-join-pattern.md` describes what the skill calls a "tokenized session join flow."

5. **Follow the lifecycle to its end.** The skill gives the order of a session as `init -> joinSession -> media/control -> leave -> cleanup`. After the media and control stage, the app leaves the session, and cleanup follows as the last step.

6. **Run the preflight.** `RUNBOOK.md`, listed under Operations, is a 5-minute preflight and debugging checklist.

The skill's own "Start Here" reading order is `SKILL.md`, the Lifecycle Workflow, the SDK Architecture Pattern and then the Setup Guide.